**`header_count` on `mcp_server_created`: what does it count, and why is it sometimes missing?**

It counts the request headers that the request declared when an MCP server was added to the organization. The field belongs to the `mcp_server_created` activity in the Compliance API feed at `GET /v1/compliance/activities`, and it is an optional number that can also be null. You get it when the request declared an auth method or declared no auth. In any other case the field is absent. A parser should handle the absent case separately from a count of zero, since absence reflects what the request declared about authentication. The same activity's `auth_method_type` field reports the declared method when there was one.